**The /brainstorming command in Superpowers**

Skills in Superpowers, a plugin for Claude Code, are invoked with slash commands. One of them starts the brainstorming skill:

```
/brainstorming
```

The plugin's Claude marketplace listing says this command explores requirements and design before implementation. It describes the plugin's brainstorming sessions as Socratic and says that they refine requirements before coding begins.